A communications lead is tired of pasting the same three paragraphs into her AI chat: how the company sounds in writing, what the columns in her data mean, and who has to sign off before anything ships. She asks a colleague what would actually differ in another tool.

Anthropic's guide to deploying Claude across an organization says the difference between Claude Cowork, its desktop product for knowledge work, and a chat window is agency. In Cowork, the user does not re-explain brand voice, data schema or approval process on every turn, because Claude holds that context across the task.

The guide describes Claude moving "between the spreadsheet, the slides, and the memo the way a colleague would." For a launch that involves all three, her tone and sign-off steps stay in context as Claude goes from one document to the next.